**Q: We build with Maven. What belongs in the `pom.xml` so our Java service can call Claude in Amazon Bedrock?**

Add two dependencies, both under the group `com.anthropic` and both at version 3.27.0: `anthropic-java` and `anthropic-java-bedrock`. A Java project calling the `bedrock-mantle` endpoint needs the pair, so don't stop after the first one.

```xml
<dependency>
    <groupId>com.anthropic</groupId>
    <artifactId>anthropic-java</artifactId>
    <version>3.27.0</version>
</dependency>
<dependency>
    <groupId>com.anthropic</groupId>
    <artifactId>anthropic-java-bedrock</artifactId>
    <version>3.27.0</version>
</dependency>
```

If another module in your organization uses Gradle, the same two artifacts are declared like this:

```kotlin
implementation("com.anthropic:anthropic-java:3.27.0")
implementation("com.anthropic:anthropic-java-bedrock:3.27.0")
```